**Q: My Zoom SDK project on Windows won't build. It says C2259, "cannot instantiate abstract class", and points at my listener. What is it complaining about?**

According to the Zoom plugin's Windows Meeting SDK guide, this error means that one or more pure virtual method implementations are missing from the listener, for example `AuthServiceEventListener`. Pure virtual methods are the ones marked `= 0` in the SDK's interface headers, and missing even one causes the error. The notes below the error list what is missing. In this example, the absent method is `onNotificationServiceStatus`:

```
error C2259: 'AuthServiceEventListener': cannot instantiate abstract class
note: due to following members:
'void IAuthServiceEvent::onNotificationServiceStatus(...)': is abstract
```